`max_retries(0)` disables retries in the Anthropic Rust SDK (beta), and other values set how many retries are allowed, replacing the default of two. Where the method is chained decides its scope. On `ClientBuilder::from_env()` it becomes the default for all Claude API requests made by that client. On an individual call, placed before `.await`, it configures that one request.

```rust
// Default for all requests:
let client = ClientBuilder::from_env().max_retries(0).build()?;
// One request:
let message = client.messages().create(params).max_retries(5).await?;
```